# Design note: what a Python MCP weather server declares about itself

This note covers a Model Context Protocol (MCP) server built on the Python MCP SDK (2.4.0 or higher) whose two tools read from the National Weather Service API. The server tells clients and hosts about itself in four ways.

**Tool definitions come from the code.** `MCPServer` builds them automatically out of type hints and docstrings, so both deserve careful writing.

**Return data is modelled with pydantic.** Each structure is a `BaseModel` class in which every field has a description:

```python
from pydantic import BaseModel, Field


class Alert(BaseModel):
    """One active weather alert."""

    event: str = Field(description="The kind of weather event")
    severity: str = Field(description="How severe the event is")


class Alerts(BaseModel):
    """Active weather alerts for a US state."""

    alerts: list[Alert] = Field(description="Active alerts, empty if there are none")
```

This choice adds no install step. The `mcp` package uses `pydantic` for its schemas and depends on the HTTP client `httpx2`, so both arrive with it.

**Behaviour is hinted through annotations.** Because the tools only read, and the data comes from an outside service, they share `ToolAnnotations(read_only_hint=True, destructive_hint=False, idempotent_hint=True, open_world_hint=True)` from `mcp.types`. A host can use such hints to skip per-call user confirmation, for example. They are not guarantees, and a host should depend on them only for a server it trusts.

**Unused notifications are not advertised.** The server never sends list-change notifications, so the instance is created as `MCPServer("weather", version="1.0.0", subscriptions=False)`, which keeps it from claiming to send them.